**Immediate, background and post-processing transcription on Zoom**

Making exported media files searchable, working through an S3 archive in the background, and getting a single uploaded file transcribed right away are different tasks, but they all start from stored media. The Zoom plugin for Claude, a partner-built plugin in anthropics/knowledge-work-plugins, assigns all three to Zoom AI Services Scribe. Its Scribe Transcription Pipeline use case lists them as the situations that call for the `scribe` skill.